**CircleCI connector: job-level tools**

The CircleCI connector, a Claude marketplace listing that connects Claude to CI/CD pipelines through a server hosted by CircleCI, has five tools at the level of a job:

```
get_job
get_job_logs
get_job_resource_usage
list_job_artifacts
list_job_tests
```

Three are `get_` tools, named for the job itself, its logs and its resource usage. Two are `list_` tools, named for a job's artifacts and its tests.